The developer of a text-adventure game routes scenes to different Claude models, and every one of them has to cope with very long play sessions. He wants old scenes summarized without interrupting the player, and he must confirm that each model he uses allows it.

The feature he needs is background compaction, in which a summary is requested while the conversation goes on and is swapped in later. It is in beta (header `compact-2026-09-04`) for these model IDs:

- **Fable:** `claude-fable-5-2`, `claude-fable-5-1`, `claude-fable-5`
- **Mythos:** `claude-mythos-5-2`, `claude-mythos-5-1`, `claude-mythos-5`, `claude-mythos-preview`
- **Opus:** `claude-opus-5-6`, `claude-opus-5-5`, `claude-opus-5`, `claude-opus-4-8`, `claude-opus-4-7`, `claude-opus-4-6`
- **Sonnet:** `claude-sonnet-5-6`, `claude-sonnet-5-5`, `claude-sonnet-5`, `claude-sonnet-4-6`
- **Haiku:** `claude-haiku-5-5`

All eighteen are offered on the Claude API's Messages API. A cloud platform may carry fewer of them; the Amazon Bedrock Messages API, for instance, does not list Claude Opus 5.6.